**What goes in the body of a SKILL.md, below the YAML header?**

According to the skill-creator skill in Anthropic's GitHub repository anthropics/financial-services (part of the financial-analysis vertical plugin), the body holds instructions for using the skill and its bundled resources. Bundled resources are the optional files in a skill's `scripts/`, `references/` and `assets/` folders. The body is the Markdown part of SKILL.md that follows the frontmatter, which carries only `name` and `description`. Information about when to use the skill belongs in the `description` field instead, since the body is loaded only after the skill has triggered. The skill-creator guidance also asks that SKILL.md be written in imperative/infinitive form.